**Claude Tag read-only mode: which scopes do the setting rules cover, and can someone still turn Claude off by hand?**

The setting rules apply to four scopes: channels, group direct messages, workspaces, and the Slack defaults, which are Claude Tag's **Slack** page in claude.ai. Read-only mode governs the changes that people make manually in claude.ai and Slack.

While the mode is on, a manual change to whether Claude is on (`enabled`) is refused. So is a manual change to the guest policy (`guest_policy`). Neither setting has an exception, and the refusal applies to organization owners too. These rules belong to the Claude Tag API, which is in beta and open only to Claude Enterprise organizations.